**Three letters that an MCPB download link needs**

A repository called `image-processor-mcp` and a file ending in `.mcpb` have something in common: each puts the letters "mcp" into the download URL. Either one is enough to meet the verification requirement of the MCP Registry (in preview) for artifacts hosted on GitHub or GitLab releases. The requirement applies to the package URL, which is the `identifier` value in `server.json` for entries with `"registryType": "mcpb"`.